"2 hosts" is an example of all that Claude learns about a typed list in a Claude for Government setting: the amount stored, without the entries themselves. Free text typed into a setting is treated the same way. This is how the Ask Claude panel in the admin portal presents such settings to Claude. The panel also keeps back any value masked in the portal, along with keys and tokens.